# Two things named `source` in the `anthropic_skills` data source

The `anthropic_skills` data source of the Anthropic Terraform provider (public beta) uses the name `source` twice: once as an argument that narrows the request, and once as an attribute that describes each returned skill.

| | Argument `source` | Item attribute `source` |
|---|---|---|
| Role | Optional filter | Read-only description of where the Skill comes from |
| Type | String | Nested object with a `type` string |
| Values | `"custom"`, `"anthropic"` | `"custom"`, `"anthropic"`, `"anthropic_example"`, `"plugin"` |

As a filter, `"custom"` limits the results to user-created skills and `"anthropic"` limits them to Anthropic-created skills.

As an attribute, the value sits one level down, in `source.type`, and has four possibilities. A `"custom"` Skill was authored by the platform user and is private to their workspace. An `"anthropic"` Skill is published by Anthropic, shared and read-only. An `"anthropic_example"` Skill is a sample that Anthropic publishes. A `"plugin"` Skill is resolved from an installed plugin.

The item-level `source` is one of six read-only attributes on every entry of `items`. The others are `created_at`, `display_name`, `id`, `latest_version_id` and `updated_at`. Of these, `created_at` and `updated_at` are strings in ISO 8601 timestamp form, recording when the skill was created and when it was last updated.

```hcl
data "anthropic_skills" "published" {
  source = "anthropic"
}

output "origins" {
  value = [for s in data.anthropic_skills.published.items : s.source.type]
}
```